The code `credential_limit_exceeded` reports that a Claude Tag Bundle has no room for another credential. The Claude Tag API, which is in beta and available only to Claude Enterprise organizations, sends it with status `400` when you add a credential to a Bundle that already holds 100. The count covers every credential in the Bundle, so the ones that people added use up room just as the ones added through the API do.